`accessed_at` and `created_at` mark different moments on a Claude Platform Access Transparency event, the Compliance API Activity Feed record of Anthropic viewing or preserving your content. `accessed_at` gives the time of the access itself, which might be as much as 2 business days before the activity becomes visible in your feed. `created_at` gives the time Anthropic recorded the event. Visibility usually follows shortly after `created_at`, although an event can take up to 2 business days past that timestamp to appear.